# How to Schedule, Monitor and Maintain a Cloud Task in Claude Code on the Web

These steps use features that Claude Code 2.1.334 added to or improved in Claude Code on the web. A scheduled task here is a cloud Claude Code task that runs at a set time.

1. **Open the New scheduled task dialog** and find the frequency menu.

2. **Choose how often the task runs.** Version 2.1.334 put two more options in this menu. One-time runs the task once. Custom runs it on a cron schedule, which is a schedule written as a cron expression.

3. **Read the task list after a run.** The list can report three states for a cloud task's last run: it failed, it didn't run, or it needs input.

4. **Open History when a run failed.** History can say why the failure happened, which goes further than the status in the list.

5. **Confirm changes to the API token.** If you regenerate or delete a scheduled task's API token, Claude Code on the web asks for confirmation before it proceeds.

6. **Take care with Rewind in cloud sessions.** There is no Undo for Rewind in a cloud session, and 2.1.334 placed a confirmation in front of it. Selecting "Don't show again" stops that question from appearing.

For example, a dependency cleanup that is needed a single time fits One-time, while a recurring check with its own timetable fits Custom. In both cases the list is the first place to look for the last run's status, and History is the place to look for the reason behind a failure.